**Out of stock versus not served in the commerce-agents shopping agent**

An item that is out of stock and an item that is not served are treated as different cases by the shopping agent core in anthropics/commerce-agents, Anthropic's repository of Claude-based commerce agents. When the product appears in the catalog but has no stock, the name for that case is `Unavailable`. When one item or one seller is not served, the name is `NotOffered`. Both come from the `backend.py` module of the `shopping_agent` package.